Raise the limit or stream, run the tool and carry on, resume the turn: these are the follow-up actions that a Claude API client may owe after a response arrives. Which one applies depends on the response's `stop_reason`. Output cut off at the token limit is reported as `max_tokens`. A request from Claude to call a tool is reported as `tool_use`. A pause by the model during an agentic flow, which can be picked up again, is reported as `pause_turn`.